# Worked example: tracing `v1.0.0` through a DNS-authenticated MCP Registry release

A team maintains an npm-based MCP server and publishes it to the MCP Registry (in preview; breaking changes or data resets may occur) from GitHub Actions, using DNS authentication. A maintainer pushes a tag:

```bash
git tag v1.0.0
git push origin v1.0.0
```

The tag matches the workflow's `v*` filter, so the `publish` job starts with the single permission `contents: read`. After installing, testing and building, it releases the npm package. The npm credential lives in the `NPM_TOKEN` secret, separate from the registry credential, and is mapped to the `NODE_AUTH_TOKEN` variable:

```yaml
      - name: Publish package to npm
        run: npm publish
        env:
          NODE_AUTH_TOKEN: ${{ secrets.NPM_TOKEN }}
```

Next the job installs cosign and downloads the `mcp-publisher` release named in `MCP_PUBLISHER_VERSION`, here `v1.8.1`. The archive is extracted only after `cosign verify-blob` has checked it against its Sigstore bundle.

Three steps remain. The team must write its own domain where `example.com` stands, and it has enabled the optional middle step.

```yaml
      - name: Authenticate to MCP Registry
        run: ./mcp-publisher login dns --domain example.com --private-key ${{ secrets.MCP_PRIVATE_KEY }}

      - name: Set version in server.json
        run: |
          VERSION=${GITHUB_REF#refs/tags/v}
          jq --arg v "$VERSION" '.version = $v' server.json > server.tmp && mv server.tmp server.json

      - name: Publish server to MCP Registry
        run: ./mcp-publisher publish
```

In the middle step, the shell strips the prefix `refs/tags/v` from `GITHUB_REF`, which leaves `1.0.0`. Then `jq` writes that value into the `version` field through a temporary file, so the published `server.json` carries the version from the Git tag.